AI Fluency, the subject of Claude Academy's AI Fluency for Students course, is presented in the lesson "AI in career planning" as a career skill in its own right. The lesson says that it is becoming valuable, and that students should both develop it and highlight it. It appears among the lesson's key takeaways as something to showcase.